**What to gather before checking customers for ZDR**

Collect each customer company's legal name and primary domain into one list before you test who can get zero data retention (ZDR) through your Claude Platform product. Any customer that you intend to mark also needs a user profile. Companies that keep eligible traffic apart by using workspaces have one more requirement, which is Legacy ZDR. These items are among the prerequisites for the end-customer ZDR eligibility check, where end customers are the customers your company serves.